# Briefing for users: what changed in the December 17, 2026 Claude Desktop update

This briefing is for people whose organization runs Claude Desktop as a third-party (3P) deployment. Version 19.39161.1 (2026-12-17) brought three changes that showed up in everyday work.

A shell command could be refused even in Manual mode. In the Claude tab, the model provider began checking shell commands whether or not Auto mode was on, and commands that it flagged did not run. This held on Vertex AI, Foundry, Claude Platform on AWS, Claude Models on Google Cloud (Anthropic managed) and Amazon Bedrock. On Bedrock, Sonnet 4.5, Opus 4.1 and older models were the exception. Someone on Bedrock with Opus 4.1 was therefore outside the change, while a colleague on Vertex AI was inside it.

Long conversations were summarized at a different point. With Claude Sonnet 5.5 and Claude Haiku 5.5 in the Claude tab, Claude began summarizing a long conversation at about 467,000 tokens. The new point costs less.

The built-in Microsoft 365 connector learned new tasks. Claude could find SharePoint sites with the tool `sharepoint_find_site` and search for flagged email. It could also mark email as read or unread, provided that `scope` includes `Mail.ReadWrite`. A person who had already chosen "Always allow" could still see permission requests again, because nine of the connector's tools asked anew after the update. The repeated requests also came up in scheduled tasks.